**I run just one organization in our Claude for Government tenant and want to see hourly usage per person. Is a tenant usage key what I need?**

No, use the Analytics API with your organization's own key. Tenant usage keys, which are in beta, are meant for tenant administrators and for teams that need usage and estimated cost for several organizations inside their own tools. They report across organizations, as a total or split by organization.

Each of your three needs points to an organization's key: figures for a single organization, figures by member, and figures by hour. A tenant usage key fits when, for example, a central team pulls the monthly estimated cost of every organization in the tenant into one spreadsheet.